Sometimes you have text highlighted in VS Code that you do not want to send with your next message to Claude. The Claude Code extension shows a count of the selected lines in the prompt box where you type. Removing the selection affects only that one, since the count comes back once you highlight something else. To remove it, click the **X** next to the count.